**Reading a 403 from tunnel token rotation**

If rotating an MCP tunnel's token through the Claude Admin API fails with HTTP status 403, the place to look is `error.details.error_code` in the response body. Beyond the general HTTP errors that any method can return, `POST /v1/organizations/tunnels/{tunnel_id}/rotate_token` has one listed code of its own, which is `sandbox_egress_restricted`. This beta route, Rotate Tunnel Token, is deprecated and due for removal after a migration window, with `/v1/tunnels` on the Claude API as its successor.